Bioinformatician Elke asks Claude in Cowork to fetch her lab's repository, and `git` reports only a closed connection. In a second repository, Git LFS stops with an `Authorization error`. Neither message gives a reason.

Blocked commands in a Cowork task usually explain themselves, but these two don't. Where `github.com` is download-only, SSH remotes (`git@github.com:`) and Git LFS are both blocked. An SSH remote yields a closed connection for both fetch and push, and Git LFS yields the `Authorization error`.

To clone or fetch, Elke uses the repository's `https://github.com/` URL in place of the SSH remote:

```text
git clone https://github.com/example-lab/pipeline.git
```

Pushing remains blocked over HTTPS, so she does that from a terminal on her own computer. The download-only rule doesn't apply when **Which sites to allow** is **Any website** or her organization's **Domain allowlist** is **All domains**.